**Is `size_bytes` on a Claude artifact version a character count?**

No, it counts bytes. The Claude API compliance endpoint `GET /v1/compliance/apps/artifacts/{artifact_version_id}` returns `size_bytes` as a number giving the size, in bytes, of the artifact content once it is encoded as UTF-8. The content measured is the artifact text that the sibling `/content` endpoint returns, so you can learn how large a version is from the metadata call before downloading anything. To reproduce the figure locally, encode the text as UTF-8 and measure the length of the encoded bytes. The `md5` field in the same response is computed over that same UTF-8 encoding.